**If you had to bet on one Google-side mistake behind a rejected Workload Identity Federation exchange with Anthropic, what would it be? My Cloud Run service can't get a Claude API token.**

Bet on a missing `email` claim. It is the most common Google Cloud-side cause of a failed Workload Identity Federation (WIF) exchange. The recommended federation rule matches the service account's `email` along with its `sub`, so the Google-signed identity token has to carry that claim. Ask the metadata server for it with `format=full`:

```text
GET http://metadata.google.internal/computeMetadata/v1/instance/service-accounts/default/identity?audience=https://api.anthropic.com&format=full
Metadata-Flavor: Google
```

Fetch a new token with that URL, decode it to confirm that `email` is now present, and retry the exchange at `POST /v1/oauth/token`. Other causes are possible, so if it still fails, read the deny reason on the authentication history page in the Claude Console.